A gym owner named Aisha is opening a second location and has written four lines about it: who she wants to reach, where they live, what the offer is and how much she can spend. She needs those lines turned into something she could actually set up on TikTok.

That is the job of `tiktok-campaign-build`, a skill in the TikTok Ads Skills by PaidSync.ai plugin in the Claude marketplace. It plans a complete TikTok campaign from a short brief. The plan sets out the objective, the optimisation event (the event the campaign optimises for), and the budget and bid. It defines ad groups with their locations, audiences and placements, and it includes ads whose ad text is counted to the limit. Aisha's four lines serve as the brief from which the skill works.